A freelance translator works at a laptop in the morning, on an office computer in the afternoon and on her phone on the train. She wonders whether each place has its own way of getting into her Claude account.

The login choices are the same everywhere. Claude in a web browser at claude.ai, the Claude desktop app and the Claude mobile apps each show two options when opened. "Continue with Google" uses the credentials of a Google account. "Continue with email" sends a login link to the address she types in. She picks whichever suits her on the screen in front of her: the Google button if she wants to use her Google account, or the email field if she prefers to log in with her email address.